**New to this SDK. Do I have to write my own paging loop to get all Claude models in Python?**

You don't. `client.models.list()` in the Python SDK calls the Claude Models API and returns a page object, and that object auto-paginates: looping over it carries you through all the models with no paging code of your own. Iterate the page object directly, and do not use its `.data` attribute for this. With `client` as your API client:

```python
for m in client.models.list():
    print(m.display_name, m.max_input_tokens)
```

A list comprehension over `client.models.list()` works the same way.